Debugging a request that offers both web search and code execution often starts with finding out which of the two Claude invoked and what arguments it passed. Both tools run on the server, and the Messages API response records each call among its content blocks. In the Anthropic Go SDK, that record has the type `anthropic.ServerToolUseBlock`; match it in the type switch and print `b.Name` with `b.JSON.Input.Raw()`.

```go
for _, block := range response.Content {
    switch b := block.AsAny().(type) {
    case anthropic.ServerToolUseBlock:
        log.Println("server tool", b.Name, "called with", b.JSON.Input.Raw())
    }
}
```